**Q: Which agent, model and environment did a Managed Agents session start with? Can a trace tell me?**

Yes, look at the `anthropic.sessions.create` OpenTelemetry span, emitted for the request that creates the session. Four attributes cover it:

- `gen_ai.agent.id`: the ID of the agent that the session was created from.
- `gen_ai.agent.name`: that agent's name.
- `gen_ai.request.model`: that agent's model, which runs the primary thread.
- `anthropic.session.environment.id`: the ID of the session's environment.

All four are strings. When the create request failed, the Anthropic SDK's span has no `gen_ai.agent.name` and no `gen_ai.request.model`, so queries that filter on those two attributes miss the SDK spans of failed requests.